**Looking up registered end customers**

To check what is stored for one registered end customer, a platform using Anthropic's beta User Profiles API fetches that customer's profile by its ID, through the operation named Get User Profile:

```
GET /v1/user_profiles/{user_profile_id}
```

Seeing the profiles across the organization calls for the same method without an ID. The default ordering puts the newest profiles at the top, and this operation is named List User Profiles:

```
GET /v1/user_profiles
```